**Worked example: asking a person before keyboard input (Python)**

A developer has written `MyDesktop`, a driver for the beta computer toolset in the Claude Python SDK. It implements `type` and `key`, so its constructor would raise a configuration error without a `confirm` callable; the same holds for `hold_key`, and the only exemption is disabling those tools in `configs`. The developer wants a person to approve keystrokes while screenshots flow freely.

```python
from anthropic.tools.computer import BetaComputerConfirmContext

ASK_FIRST = {"type", "key", "hold_key"}


def confirm(context: BetaComputerConfirmContext) -> bool:
    if context.member not in ASK_FIRST:
        return True
    detail = context.input.to_dict()
    return ask_user(f'Allow the "{context.member}" tool with this input?\n{detail}')


desktop = MyDesktop(display, confirm=confirm)
```

Here `ask_user()` is the developer's own function that prompts someone and returns a boolean, and `display` is the object the driver controls. `context.member` names the tool and `context.input` holds its arguments.

Trace three calls. A `screenshot` is outside `ASK_FIRST` and runs at once. So does a `left_click`. A `type` call triggers the prompt, and if the person declines, the call receives an error result while the run carries on. Claude then reads `The user did not grant permission to run 'type'. Do not retry it unless the user asks you to.`

To bring clicks under approval, extend the set with eight names: `left_click`, `right_click`, `middle_click`, `double_click`, `triple_click`, `left_click_drag`, `left_mouse_down`, and `left_mouse_up`. Either way, this function approves any tool missing from the set, including one added to the driver later.